**Why Claude doesn't wait for your subagent in Claude Code**

In an interactive terminal, VS Code, or desktop session on your machine, you may find that `web-fetch` is the only subagent Claude is able to wait for. One cause is fork mode, the Claude Code behavior under which Claude may start forks, subagents that inherit the conversation, by itself. As long as that mode stays on, waiting for any other subagent is ruled out in those sessions. The mode is the default from v2.1.302, and from v2.1.232 in interactive terminals.